**Beta header for keep-tail compaction: only on the summarize call, right?**

No, it goes on both calls. Keep-tail compaction on the Claude API, which summarizes older turns and retains recent ones verbatim, is in beta under the header `compact-2026-09-04`. The request that asks for the summary needs it, and so does the next request, which sends the summary block plus the kept turns. In the Python SDK, pass it through `betas`:

```python
summary = client.beta.messages.create(
    model="claude-opus-5-6",
    max_tokens=16000,
    betas=["compact-2026-09-04"],
    messages=older,
    compaction={"type": "summarize"},
)

response = client.beta.messages.create(
    model="claude-opus-5-6",
    max_tokens=8192,
    betas=["compact-2026-09-04"],
    messages=history,
)
```

Here `older` holds the turns to summarize, and `history` holds the returned summary message, the kept turns and the new `user` message.